**Q: We set `seats: 2` in Claude Approvals, so at least one person always has to click approve, even with `reuse` on. Correct?**

Not always. `seats` is how many accounts a rule requires, and an author can count as one without approving. If your `reuse` key keeps approvals after a push that changes the diff, authors who counted that way at an earlier commit can continue to count. Two such authors can meet `seats: 2` without anyone approving.

To prevent it, exclude authors in `.claude/approvals.yml`:

```yaml
seats: [{ count: 2, from: [humans, "!pr/authors"] }]
```

The quoted `"!pr/authors"` item takes the pull request's authors out of the `humans` list. Make that exclusion in the rule's verdict and in its overrides too.